**Disable versus delete: what happens to our Claude data in each case?**

*We're cleaning up old cloud keys, and one of them is attached to Claude.*

Take that key off the cleanup list. Under customer-managed encryption keys (CMEK), Anthropic encrypts certain data at rest with the key you hold in AWS KMS, Google Cloud KMS, or Azure Key Vault, so both actions affect that data:

- **Disabling:** within about an hour, Anthropic can no longer decrypt the data that the key protects.
- **Deleting:** Anthropic can't recover the data that the key protects.

Creating a fresh key beforehand won't get around this, because a key that has been attached can't be removed or replaced.